**Where do I find my old Cowork artifacts, and how do I tell them apart from the rest?**

Select "Artifacts" in the Claude sidebar. The older ones, made in Claude Cowork before August 19, 2026, are called live artifacts, and each is marked with a "Cowork" label in that view. If the list is long, the "Filter by" dropdown at the top right narrows down what's shown. One caveat: if your message box no longer offers "Chat" and "Cowork" options, you have the new Claude experience that combines the two, and these steps may look somewhat different for you.